**A Summary of "N/A" in the tool evaluation report**

The Summary field in the Claude Cookbook "Tool evaluation" report (Python notebook, September 10, 2025) normally holds the agent's account of the steps it took on a task. It can also read "N/A". That value does not mean the task failed. In the sample report, the task asking for the surface area of a sphere with a volume of 500 cubic meters showed "N/A" as its Summary, yet it was marked ✅ with the answer `304.65`, and the agent's Feedback on the calculator tool was displayed in full.